The CoinMarketCap plugin for Claude has several tools named for overviews, analysis and attribution of price moves. Its Claude marketplace listing includes `daily_market_overview` and `perp_contract_analysis`, three tools ending in `_deep_analysis` (`btc_deep_analysis`, `altcoin_deep_analysis` and `majors_deep_analysis`), and two ending in `_price_move_attribution` (`btc_price_move_attribution` and `altcoin_price_move_attribution`). These seven are part of a list of 22 tools, which the page gives by name.